**Writing an ops runbook: what are all the routes for disconnecting a user who signed in with Claude?**

List three. Each ends the sign-in connection, the lasting link between your app and the user's Claude account:

1. **From your app:** call the revocation endpoint, `https://auth.claude.com/v1/oauth/revoke`, with the user's newest refresh token.
2. **In the Claude Console:** a developer unlinks the user by connection ID.
3. **On claude.ai:** the user unlinks your app themselves.

Put a warning above all three, because no unlink can be undone, whichever route is used. Linking again takes a fresh sign-in in which the user approves offline access, and that makes a new connection. Note also that signing in with Claude is a Beta Service whose endpoints can change.